Anthropic offers signing in with Claude as a Beta Service, which means prerelease software. Developers use it under their agreement with Anthropic, for example the Commercial Terms of Service, and under the Service Specific Terms. While the beta lasts, the feature's endpoints, parameters and behavior can change, and Anthropic warns that it might not be suitable for production use.